Anthropic's deployment guide for the legal industry covers each Claude product, the connectors and practice-area plugins purpose-built for legal work, and a three-phase adoption plan. It also contains a product matrix showing when to use Chat, Claude Cowork, the Claude Microsoft 365 add-ins, and Claude Platform. Anthropic announced the guide on May 15, 2026, in the article "Deploying Claude across the legal industry."